**I assumed `max_iterations` is a hard ceiling on everything the Claude tool runner does in Ruby. True even when I supply tool results myself?**

Not for those turns. In the Ruby tool runner (beta), you take over a turn by calling this inside `each_message`:

```ruby
runner.feed_messages(
  { role: "assistant", content: message.content },
  { role: "user", content: tool_results }
)
```

The take-over does its main job: the tool function doesn't run. But `max_iterations`, which otherwise bounds the loop, doesn't count turns handled this way. If the same call gets requested and denied repeatedly, that setting won't end the run. Keep your own counter of taken-over turns and stop once it reaches the limit you choose. Include a `tool_result` for every call in `tool_results`.